Amazon Bedrock (bedrock-runtime) lists the effort parameter, which controls how many tokens Claude spends on a response, for the Messages API only. There, `output_config.effort` is available on Claude Fable 5.2, Claude Mythos 5.2, Claude Fable 5.1, Claude Mythos 5.1, Claude Fable 5, Claude Opus 5.6, Claude Opus 5.5, Claude Opus 5, Claude Opus 4.8, Claude Opus 4.7, Claude Opus 4.6, Claude Opus 4.5, Claude Sonnet 5.6, Claude Sonnet 5.5, Claude Sonnet 5, Claude Sonnet 4.6 and Claude Haiku 5.5. Claude Mythos 5 is absent from this list.